A weekly pricing report is more useful when it says compute costs fell 15% than when it repeats the same static data. Likewise, an incident agent starts with more context if it notices that an alert resembles a DNS resolution issue from two weeks ago caused by a misconfigured TTL. Both depend on saving findings after a run and consulting them before the next. Claude Managed Agents provides this through the memory store.